An analyst named Oyelaran wants to know how much of his company's Claude Code cache writing uses the short lifetime and how much the long one. His first query shows requests with cache writes but zeros in both breakdown columns.

Claude Code v2.1.300 or later adds two attributes to the OpenTelemetry `claude_code.api_request` event. `cache_creation_5m_tokens` is the number of tokens that the API response reports as written to the prompt cache with a five-minute lifetime, and `cache_creation_1h_tokens` is the number written with a one-hour lifetime.

The zeros have a simple cause: when the API response doesn't report the split, both attributes are `0`, even if `cache_creation_tokens` is above zero. Oyelaran should keep `cache_creation_tokens` as the total and treat those rows as having an unknown split.